Ingrid wants her publishing server to hand editorial playbooks to AI clients, and to let them browse folders. So far only the top folder of each playbook answers; nested ones do not.

The MCP Skills extension (`io.modelcontextprotocol/skills`) fits. Servers MUST serve valid Agent Skills (directories with a `SKILL.md` file) and implement the declared methods, including base Resources support. That means `skills/list` and `skills/get`, with files served through `resources/read`. The declaration goes in `server/discover` (protocol revision `2026-07-28` or later):

```json
{
  "capabilities": {
    "resources": {},
    "extensions": {
      "io.modelcontextprotocol/skills": {
        "directoryRead": true
      }
    }
  }
}
```

Declaring `directoryRead: true` signals support for `resources/directory/read`, and the server MUST then support every directory in the served skill namespaces. Ingrid must cover the nested folders, or leave the extension object empty, since the setting defaults to `false`.